A freelance web analyst named Tomasz works for several clients who use Microsoft Clarity. Before he adds a plugin to Claude, he wants to know whether it covers his usual questions: why people click in odd places, whether script failures matter, and how far an export can be trusted.

The marketplace listing for Clarity Insights Skills - Automations.app answers this. According to that listing, the plugin's 17 skills cover behavioral metric contracts, heatmap confidence, click and scroll diagnosis, conversion maps, content and user intent, performance and script errors, funnel evidence, cohort mix, export limits, and consent-aware CRO decisions. His question about odd clicks falls under click and scroll diagnosis. Script failures come under performance and script errors, and his export question matches export limits.